A developer's expense-review bot has one prose document that covers everything: how to word a rejection tactfully, how to total line items, and the table of category codes. She wants the totals computed identically every time, while the wording should adapt to the case.

Agent Skills on Claude Platform let her split that document by purpose. A Skill is a directory that can hold three types of content, each with its own strength. Instructions, written in Markdown, suit flexible guidance. Code, meaning scripts that Claude runs using bash, suits reliability because it provides deterministic operations. Resources, meaning reference materials, suit factual lookup.

The advice on tactful rejections needs judgment, so it stays as instructions. The totaling becomes a script. The category table becomes a reference file that Claude reads when it needs an exact code.